**Two clusters, two CAs showing for our Claude Enterprise MCP tunnel, and nobody wrote down which goes with which. Can that be worked out after the fact?**

Yes, by fingerprint. On each install of the tunnel stack, print the SHA-256 fingerprint of its certificate authority (CA) certificate. The output is 64 hexadecimal characters. Open the tunnel's page, look under **Certificates**, and find the CA that matches those characters: that entry belongs to the install where you printed them. Repeat on the second cluster.

Printing it yourself applies to release 3.0.0 or later. For an install on an earlier release, ask your Anthropic account team for the fingerprint. Finish the matching before asking an Owner or Primary Owner to revoke either CA, since an install still using a revoked CA fails requests immediately.